Two machines carry the same flaw and the same severity label. One faces the internet and runs a core business system, and the other sits behind layers of protection. A vulnerability manager wants a list that tells them apart.

The Cogent case study on claude.com explains why the labels match: traditional risk scoring assigns severity by the vulnerability itself rather than the environment it lives in, even though a large enterprise typically faces millions of vulnerability-asset combinations at any time. Cogent's agents, which use Claude as their reasoning layer, assess four things instead: real-world exploitability, how critical the affected asset is to the business, whether it is exposed to the internet, and which compensating controls are already in place. The output is a ranked list reflecting actual business risk, and the study says false positives drop.